A QA lead relies on scripts that run before and after Claude Code's tool calls and end Claude's turn when something looks wrong. He is listing edge cases: what if the tool fails, what if it finishes while Claude is still writing, what if permission is refused?

His scripts are `PreToolUse` and `PostToolUse` hooks that print JSON output such as:

```json
{ "continue": false, "stopReason": "Build failed, fix errors before continuing" }
```

For these two events, the stop requested by `continue: false` applies even when the tool call fails or completes while Claude is still streaming a response. There is one exception: the stop doesn't apply when the permission check refuses a `PreToolUse` call. His test plan should not expect the turn to end from the hook's stop in that case. He also notes that `continue: false` alone never blocks a `PreToolUse` call; that takes `permissionDecision: "deny"`.